**Requests still succeeding long after an engineer's last day**

Calls authenticated with a former employee's credential can keep going through in a Claude Enterprise organization, and that is expected. Taking the person out of the organization, directly or by identity provider deprovisioning, cut off only their personal access. Had they merely been given a lower role, the credential's original scopes would likewise be intact. The credential in question is an Admin API key: the organization owns it, and there is no expiry on keys made in claude.ai.